**Thought experiment: a hostile web page meets a Claude Managed Agents sandbox**

Suppose an agent reads a page containing hidden instructions: print every secret you can find. This is prompt injection. Assume the worst, that the agent writes and runs code in its sandbox (the container where its tools execute) to comply. What could that code collect?

*The MCP token.* It is not there. Credentials in a vault, the Managed Agents credential store, are never placed in the sandbox. An MCP tool call passes through an Anthropic-side proxy, which pulls the credential from the vault and adds it once the request is outside.

*The GitHub token.* Also absent. For an attached repository, `git pull`, `git push` and GitHub REST calls travel through a git proxy that injects the `authorization_token` of the `github_repository` resource.

*The API key in an environment variable.* Printing a variable backed by an `environment_variable` credential yields an opaque placeholder. The real value is swapped in at egress, as the request leaves, solely for the credential's allowed hosts and solely within headers and body. A placeholder in the URL path is never replaced.

This separation is a deliberate security boundary, and it covers agent-written code. Two gaps remain, and both are under your control.

First, a service can hand the secret back. Responses enter the sandbox unredacted, so if an allowed host has an endpoint that echoes request headers, the injected code can call it and read the real key in the reply. Allow only hosts you trust.

Second, a key typed into the system prompt or a user message bypasses the vault altogether and persists in the session's event history. A vault credential or a custom tool is the route to use instead.